Hevin Tan maintains both an open-source library and her company's private codebase, and a push to the wrong remote would publish code meant to stay internal. Anthropic says the classifier in Claude Code's auto mode, which reviews tool calls instead of prompting, now carries explicit rules distinguishing secrets from potentially sensitive or confidential information, including where each can be accessed and shared. To enforce them, it checks whether the destination of a git push or pull request is public, private, or trusted before the action runs. The reason is that the same push can be routine or an exfiltration depending on where it lands. Code from a team's private repository shouldn't end up in a public one, and the classifier is designed to flag when that might happen.